**Q: Can I set Claude Tag's personal connector controls channel by channel, like most other admin settings?**

No. These settings apply to the whole organization rather than per scope (a channel, a workspace, or the organization). You reach them on the Personal connectors tab under Claude's access at `claude.ai/admin-settings/claude-tag`.

The tab holds two things. The first is the list of topics an Owner adds to the sensitive-content check. The second, on the Enterprise plan, is whether Claude holds every result of a member's connector task for that member's review before posting it. Members still pick their own personal tools on their Your connectors page at `claude.ai/customize/connectors/yours`.